**Four origin errors in fallback credit, side by side**

A fallback credit token is the value that a refused Claude request can return and that a retry on another model redeems. The feature is in beta (header `fallback-credit-2026-07-01`). Several errors concern neither the request body nor the token's text. They report that the retry came from somewhere other than where the refusal did. All of them are 400 `invalid_request_error` responses, and each message begins with `fallback_credit_token:`.

| What differs | Rest of the message | Remedy |
|---|---|---|
| Workspace | `does not belong to this workspace` | Resend from the workspace that got the refusal |
| Organization | `does not belong to this organization` | Use the credentials of the refused request |
| Caller identity, on Amazon Bedrock or Claude Models on Google Cloud (Google managed) | The organization message, ending in `this account` | Use the credentials of the refused request |
| Platform | `was issued on a different platform` | Retry on the issuing platform, or omit the token |

The third row follows from how those two platforms are organized. Amazon Bedrock and Claude Models on Google Cloud (Google managed) have no workspaces, so the token is tied to the caller identity instead. The wrong-organization error still exists there, but its final words are `this account`.

The fourth row matters to applications that fail over between providers. Suppose that a request is refused on Microsoft Foundry and the retry is routed to the Claude API. The token from Microsoft Foundry has no value on the second platform. The application must choose between sending the retry back to Microsoft Foundry with the token and staying on the Claude API without it.